**Permissions and trigger for an automated security review**

Leaving comments on a pull request requires write access to pull requests, so the Quick Start workflow of Anthropic's claude-code-security-review GitHub Action grants that alongside read access to contents:

```yaml
permissions:
  pull-requests: write  # Needed for leaving PR comments
  contents: read

on:
  pull_request:
```

The `pull_request` event starts the workflow, and the job's runner is `ubuntu-latest`. According to the Quick Start, the file belongs at `.github/workflows/security.yml` in the repository being reviewed.